`initial_events` is an array parameter of Update Deployment (`POST /v1/deployments/{deployment_id}`), the beta Claude API endpoint for Claude Managed Agents deployments. The array that is sent fully replaces the deployment's existing initial events. It must hold at least 1 event and no more than 50. Omitting it preserves the current events, and it cannot be cleared. An initial event in an example deployment looks like this:

```json
{"type": "user.message", "content": [{"type": "text", "text": "Compile yesterday's orders into report.md."}]}
```